**Q: Part 0 of privacy-legal's setup interview: does it decide which features I get?**

No. Part 0 of the `cold-start-interview` skill in the privacy-legal plugin (from Anthropic's claude-for-legal repository) is titled "Who's using this, and what's connected." It consists of three quick questions that come before any privacy specifics, and the skill says of them: "These shape how the plugin works, not what it can do." They cover who will use the plugin day to day, the user's practice setting, and which integrations are connected. The answers change things such as how outputs are framed and how escalation is routed.